**Q: Did security factor into Outtake picking Claude for its Recon Agent?**

It did. Anthropic's July 22, 2026 article says the Outtake team chose Claude in part because of its strength against prompt injection. The article does not name a specific Claude model version for that assessment. The concern is practical, because the Recon Agent is an autonomous cyber investigator that can interact directly with malicious login pages to see where stolen credentials go. Model choice was only one part of the defense. The lesson the article draws is that prompt injection is a real threat, so putting an agent in a sandbox or giving it armor is essential.